Client-side fallback is middleware in the Claude SDKs that sends a refused Messages API request to the next model in a list you provide. Claude Platform on AWS offers it in beta for nine models: Claude Fable 5.2, Fable 5.1, Fable 5, Opus 5.6, Opus 5.5, Opus 5, Sonnet 5.6, Sonnet 5.5, and Haiku 5.5. The Claude Mythos family has no entry on this platform's list.